**I often think of work tasks when I only have my phone on me. Can I pass one to Claude on my computer somehow?**

Yes, provided you pair the Claude mobile app with the Claude desktop app. Once the two are paired, you can share a task from your phone and Claude can get started on it in Cowork on the desktop. Anthropic's download page presents this under the heading "Hand a task to your desktop". Check your plan first: Claude Cowork is available on Pro, Max, Ultra, Team, and Enterprise, and it is not part of the Free plan. For coding tasks there is a separate mobile feature, Remote Control, which sends tasks to the Claude Code CLI.